# Decision guide: what an NCR allows in customer-facing output

This guide applies to the `root-cause-capa` skill of the claude-for-manufacturing plugin, published in the GitHub repository anthropics/claude-plugins-official. The skill works from a nonconformance report (NCR) emitted by `ncr-writeup`, and the NCR contract, now at version 4, sets these conditions.

**Is the NCR approved?** The field `approval_state` takes the values `draft`, `approved` or `rejected`. Unless it is `approved`, the skill blocks anything customer-facing. The investigation itself may still go on as a draft.

**Is the suspect quantity a floor?** If `qty_suspect_is_minimum` is true, the scope must read "at least N" everywhere it is printed, and that includes the 8D report and the customer pack.

**Is traceability incomplete?** With `traceability_complete` false, the widened scope and the reasoning behind it are carried forward. The skill never narrows that scope again.

**Could parts have reached a customer?** An escape is the case where containment places parts at or past a customer. When `escape_possible` is true, two items move forward with the record: the conditional customer notification, which goes only if parts are found to have shipped, and the shipment check that settles the question. No customer-facing pack may present the escape as ruled out.

**Is the record from the earlier contract version?** A version 3 NCR that lacks the version 4 fields is not blocked for that reason. The skill degrades instead: it reads `qty_suspect` as possibly a minimum, regards the escape as not ruled out, and says that the record predates those fields.